When a Claude API request to Claude Mythos 5 leaves effort unset, the model runs at `high` effort and chooses for itself how much thinking to do. Earlier models have a manual `budget_tokens` mode, known as extended thinking. The approach in Claude Mythos 5, where the model decides under the guidance of effort and thinking is always on, is called adaptive thinking.